**`Host.CreateApplicationBuilder` in the C# MCP client**

`Host.CreateApplicationBuilder(args)` starts `Program.cs` in the C# example client for the Model Context Protocol (MCP), right after five `using` directives. The builder's configuration is extended with `AddEnvironmentVariables()` and `AddUserSecrets<Program>()`. Once that is done, the console application can read the Anthropic API key as `builder.Configuration["ANTHROPIC_API_KEY"]`.

```csharp
using Anthropic;
using Microsoft.Extensions.AI;
using Microsoft.Extensions.Configuration;
using Microsoft.Extensions.Hosting;
using ModelContextProtocol.Client;

var builder = Host.CreateApplicationBuilder(args);

builder.Configuration
    .AddEnvironmentVariables()
    .AddUserSecrets<Program>();
```